**Self-test: five claims about IAM actions on Claude Platform on AWS**

Each claim concerns AWS IAM actions with the prefix `aws-external-anthropic`. Decide whether it is true before reading the answer.

**1. `CreateInference` lets a principal count tokens.**
False. It authorizes `POST /v1/messages`. The route `POST /v1/messages/count_tokens` requires `CountTokens`, a separate action. CloudTrail records both as Data (data-plane) events.

**2. A principal can be allowed to read a message batch by ID without being able to download its results.**
False. `GetBatchInference` is the action for `GET /v1/messages/batches/{id}` and also for `GET /v1/messages/batches/{id}/results`. The `Get*` wildcards in `AnthropicReadOnlyAccess`, `AnthropicInferenceAccess` and `AnthropicLimitedAccess` include it.

**3. Withholding `DeleteSkill` stops a principal from deleting skill versions.**
False. `DELETE /v1/skills/{id}/versions/{version}` is governed by `UpdateSkill`, as is creating a version with `POST /v1/skills/{id}/versions`.

**4. `DELETE /v1/organizations/external_keys/{id}` requires `DisableKey`.**
True. The create route, `POST /v1/organizations/external_keys`, likewise uses an unexpected verb and requires `RegisterKey`. The rest of the family is `ListKeys` (`GET`), `GetKey` (`GET /{id}`) and `UpdateKey` (`POST /{id}`). All five are Management (control-plane) events.

**5. Every compliance `GET` route has an action that starts with `Get` or `List`.**
False. Only `GET /v1/compliance/activities` does, with `ListComplianceActivities`. Under `/v1/compliance/review`, the reads use `Reveal`: `RevealAccountComplianceReviewCases` for `cases` and `cases/{id}`, `RevealAccountComplianceReviewNotices` for `notices`, and `RevealAccountComplianceReviewItem` for `items/{id}`. Answering a case through `POST /v1/compliance/review/cases/{id}/respond` requires `RespondToAccountComplianceReviewCase`. CloudTrail classifies all compliance actions as Management events.